**Q: My agent needs different tools at different stages of a long Claude API conversation. Can I swap them without losing the prompt cache?**

Mid-conversation tool changes are built for this. The feature lets you add or remove tools between turns of a conversation while preserving the prompt cache. It launched in beta on July 24, 2026, for Claude Fable 5, Claude Mythos 5, Claude Opus 4.8, and Claude Opus 5.

Your requests need to include its beta header:

```
anthropic-beta: mid-conversation-tool-changes-2026-07-01
```

With the header in place on one of those models, your agent can drop a tool it has finished with or gain a new one for the next stage.